**`client.beta.files` and `client.beta.skills` in the Anthropic Ruby SDK**

`client.beta.files` and `client.beta.skills` are the beta Files and Skills resources of the Anthropic Ruby SDK (anthropic-sdk-ruby). Version 1.67.0, released on 2026-08-27, stopped them from sending the dated headers `files-api-2025-04-14` and `skills-2025-10-02`. From that release on, they return the same shapes as the generally available `client.files` and `client.skills`. The model classes carry a `Beta` prefix and live under `Anthropic::Beta`. One exception applies: raw HTTP requests that still include those two headers continue to get the older beta shapes.

```ruby
client.beta.files   # same shapes as client.files since 1.67.0
client.beta.skills  # same shapes as client.skills since 1.67.0
```